# The exchange flow of tres-wallets-upload, step by step

The TRES Finance plugin for Claude Code includes a skill named tres-wallets-upload, which onboards on-chain wallets and exchange accounts into Tres Finance. It requires a connection to the TRES Finance MCP. When the user chooses exchange accounts, the skill has Claude follow six steps, labelled EX-1 to EX-6, in strict order.

**EX-1: guide and selection.** Claude is told to show the Tres Finance Exchange Integration Guide before any exchange is connected, and the user then picks an exchange. The guide is at https://help.tres.finance/article/integrating-your-exchange-accounts-with-tres-finance.

**EX-2: required fields.** The credential fields that the chosen exchange needs are fetched from Tres.

**EX-3: credentials.** The same guide link appears a second time, ahead of the request for credentials, which are gathered in conversation.

**EX-4: queue.** Each account goes into a pending queue, and Claude displays the running list:

```
Queued accounts:
1. My Binance Account (BINANCE_EXCHANGE)
```

The user is asked whether to add another exchange or proceed to upload. Adding another returns the flow to EX-1 without losing the accounts already queued.

**EX-5: final confirmation.** The user reviews the queue and approves it.

**EX-6: creation.** Claude calls the TRES MCP mutation `updateBatchInternalAccounts`, which takes an `internalAccounts` argument of type `[InternalAccountInput]`. All queued accounts go in a single batch call where possible. The response has two parts. `internalAccounts` gives the `id`, `name`, `identifier`, `parentPlatform` and `status` of each account, and `validationResults` gives an `iaIdentifier` together with an `issueType` and an `errorMessage`.